To run the Claude Platform MCP tunnel stack on Kubernetes, you need something that deploys it and links it to a tunnel. Anthropic's Helm chart handles both jobs, producing one Deployment for the whole stack. A tunnel already created in the Claude Console can be reused, and otherwise the setup hook in the chart can provision a new one. MCP tunnels are in research preview.